# Troubleshooting: a saved Config value has no effect in Claude for Government

**Symptom.** An organization owner has a value saved under Config, but members don't receive it, or the setting can't be edited.

**First check.** Expand the setting to open its chain view, which shows the value in effect and where it came from. For settings that may contain secrets, such as telemetry headers, the view only indicates that a value exists. The hidden contents are expected behavior and not a fault.

**Cause 1: the setting is a restriction and the value is looser.** Levels below the tenant can tighten a restriction but can't relax what higher levels set. With a tenant session idle timeout of 30 minutes, an organization's 15 works and its 60 has no effect. The tightest value applies, apart from values set beneath a lock.

**Cause 2: a product was turned off higher up.** A product switch, such as **Claude Desktop**, enables or disables an entire product. After an administrator turns it off at any level that applies to a person, switching it on at a lower level changes nothing for that person.

**Cause 3: a higher level locked the setting.** A lock prevents lower levels from changing a setting, and the setting shows **Locked by** the level responsible. The value saved earlier at the lower level is ignored while the lock remains and takes effect again if the lock is removed.

**Cause 4: the label reads Locked by Anthropic.** Anthropic set this lock at the application level, and the tenant did not. It appears on features that Claude for Government doesn't offer, and only Anthropic can unlock or alter those settings.